**Q: I've always started job ads with "We are looking for an experienced..." and then the title. That's a safe opener for a post built with the Small Business plugin, right?**

No. The Job Post Structure Guide, a reference file in the job-post-builder skill of Anthropic's Small Business plugin, uses "We are looking for an experienced marketing manager." as its example of a bad opener. It asks instead for an opening hook of 2–3 sentences that leads with the why: why the role exists, what problem it solves, or what moment the company is in. Its good example reads, "We're doubling our go-to-market team this year and need someone to own how we show up in enterprise accounts — from first touch through renewal." The guide says the why is what makes a candidate stop scrolling.